**Q: I heard that a GitHub repo with one JSON file is enough to host a Claude Code plugin marketplace. True?**

True, provided the file is properly formatted. A Claude Code plugin marketplace is a curated collection where developers discover and install plugins. Anthropic's October 9, 2025 announcement says that all you need to host one is a git repository, a GitHub repository, or a URL with a properly formatted file named:

```
.claude-plugin/marketplace.json
```

GitHub is therefore one of three hosting options, alongside a git repository or a URL. Anthropic points to its documentation for the details of publishing a marketplace.